A data manager has a stack of returned pill bottles and diaries and needs one number showing how faithfully each participant took the study drug. Anthropic's clinical-trial-protocol skill, in the GitHub repository anthropics/healthcare, supplies that number as a compliance calculation in protocol Section 6.5, to be included where applicable.

The general formula compares doses:

```
(Actual doses taken / Expected doses) × 100%
```

For continuous dosing, the skill counts days instead:

```
Compliance = (Days with medication taken / Total days in period) × 100%
```

Suppose a participant took 45 of 50 expected doses. The first formula gives 90%. If another participant on continuous dosing took medication on 21 of 28 days, the second formula gives 75%. The data manager picks the formula that matches the dosing schedule, and can compare the result with the skill's typical expectation of at least 80%.